**Q: I've used Claude Cowork on my laptop for a while and it suited me fine. Why did Anthropic bother putting it on phones and the web?**

Anthropic's stated reason was the size of the jobs. People keep giving Claude bigger ones, and work of that kind doesn't fit in one sitting: it piles up overnight, between meetings and on the train. Before the launch on July 7, 2026, Claude Cowork lived on the user's laptop, which meant that the work stopped as soon as the user stepped away. Bringing Cowork to mobile and web was Anthropic's answer to that limit, so that a long task no longer halts when you leave your desk.